# Glossary: platform names in EFS support for customer traffic

Several platform names look alike, and the differences change which models a company can offer. These entries apply to Enterprise Frontier Safeguards (EFS) for customer traffic, a beta feature on the Messages API. With it, a company approved by Anthropic gives eligible customers supported models and keeps their safety data in a bucket held by the company or the customer.

**Amazon Bedrock (bedrock-runtime).** A platform in the narrowest coverage group, limited to Claude Fable 5.2, 5.1 and 5.

**Claude API.** One of two platforms that share a list of 16 named models.

**Claude Models on Google Cloud (Anthropic managed).** The other platform with that 16-model list. Its EFS model support matches the Claude API exactly.

**Claude Models on Google Cloud (Google managed).** A separate Google Cloud offering with three supported models, all of them Fable: Claude Fable 5.2, Claude Fable 5.1 and Claude Fable 5. A company starts here by following the Google Cloud setup steps for platforms.

**Claude Platform on AWS.** The only platform whose entry names no individual model. Its beta Messages API support reads "All models".

**Coverage group.** An informal term for platforms with the same model support. There are three: all models (one platform), 16 named models (two platforms) and three Fable models (two platforms).

**Managed by.** The detail that settles model choice on Google Cloud. Saying that a deployment is on Google Cloud isn't enough, because the supported count is 16 when Anthropic manages the offering and three when Google does.